`failed` is the `status` value for a tool call that has ended with an error on the Claude Messages API. A `tool_result` block with `status: "failed"` means the same as one with `is_error: true`, and it follows the same content rule: `content` must be text and can't be empty. The `status` field is part of async tools, which Claude Opus 4.8 and newer models support for slow custom tools. Use `failed` or `is_error: true`, never both, since one block can't carry the two fields together.